The halt text for Claude's computer use toolset (`computer_toolset_20260801`) is the fixed message returned for actions skipped in a batch, meaning several `tool_use` blocks in one response. Actions that succeeded get their normal results, and the failed one gets `is_error: true` plus a text description of the problem. Every later action gets `is_error: true` with exactly the wording below. Claude reads the results and replans on its next turn. The browser use tool has a halt text of its own.

```json
{
  "type": "tool_result",
  "tool_use_id": "toolu_01Xf5W1sD8Q9aBcJ7kLmN2pQ",
  "toolset_name": "computer",
  "is_error": true,
  "content": "Not executed: an earlier computer action in this turn failed."
}
```